`evidence` and `ruled_out` are two list fields in the findings JSON that the `incident-triage-runbook` skill, in Anthropic's "Ship Your First Managed Agent" workshop (anthropics/cwc-workshops), has an agent save when it was handed an incident id. `evidence` takes one fact per line, each with the number or timestamp that proves it. `ruled_out` records the things the agent checked that turned out not to be the cause, along with the reason. The template shows them like this:

```json
"evidence": ["one fact per line, with the number or timestamp that proves it"],
"ruled_out": ["what you checked that turned out not to be the cause, and why"],
```